A voice call with Claude that ends on a general error message, in a Claude Enterprise organization, is the usual result when the organization's AI security server denies a voice mode request. The reason that the server supplied never appears to the caller. Voice coverage also has a gap: prompts and tool calls reach the endpoint, except for a small share of the tool calls. Organizations therefore need another control for voice alongside Inference hooks, the feature that requests these verdicts.